Working with the web from Claude calls for several basic abilities: reading how a page is structured, with references to its elements; opening URLs and handling browser history; setting form input values directly; and getting all the text on a page. Anthropic labels these DOM access, navigation control, form manipulation and text extraction. All four are provided by the custom browser tool implemented in the Browser Automation Demo with Claude, the `browser-use-demo` project of the `claude-quickstarts` GitHub repository.